After picking an interface typeface in the Claude app, such as Atkinson Hyperlegible Next, you can decide whether Claude's replies use it too. Choosing Match interface makes them share that font, while choosing Anthropic Serif sets the replies in Anthropic Serif. These two values belong to Response font, found under Settings > Appearance (Settings > General in the older layout). Claude for iOS in its refreshed look lists "Anthropic Sans" and "Anthropic Serif" for this setting instead.